**Q: My Managed Agents sandbox reaches the vendor API fine, but the vendor seems to be receiving a placeholder instead of my key. What should I check?**

Check the credential's host list. Claude Managed Agents has two allowlists, and they must agree. The environment's `networking.allowed_hosts` decides what the sandbox can reach at all. The vault credential's own `networking.allowed_hosts` decides where its secret may be substituted for the placeholder the sandbox holds. The two gaps fail differently: a host absent from the environment's list never connects, while a host absent from the credential's list connects and receives the placeholder. Your symptom fits the second case. The credential's `injection_location`, which allows `header` or `body` substitution, also has to match where the key is sent.